**Reading the token request for a Claude Managed Agents workload authorization grant**

When an agent in Claude Managed Agents needs a token for your MCP server, Anthropic posts a workload authorization grant (a short-lived JWT identifying the agent and its organization; beta, by request) to your OAuth token endpoint. The line breaks below are only for readability:

```http
POST /token HTTP/1.1
Host: auth.example.com
Content-Type: application/x-www-form-urlencoded

grant_type=urn%3Aietf%3Aparams%3Aoauth%3Agrant-type%3Ajwt-bearer
&assertion=eyJhbGciOiJFUzI1NiIs...
&resource=https%3A%2F%2Fmcp.example.com%2Fmcp
&scope=tickets%3Aread
```

**`grant_type`** decodes to `urn:ietf:params:oauth:grant-type:jwt-bearer`. The same value belongs in `grant_types_supported` in your authorization server metadata. Listing `urn:ietf:params:oauth:grant-profile:wag` under `authorization_grant_profiles_supported` is an optional way to advertise support as well.

**`assertion`** holds the grant itself. The request has no client ID and no secret. Your authorization server therefore must accept RFC 7523 JWT bearer requests without client authentication, and it must give you access to the JWT's header and claims so that you can verify them.

**`resource`** repeats the value from your protected resource metadata, here `https://mcp.example.com/mcp`. Before issuing a token, confirm that it identifies an MCP server this customer is allowed to use.

**`scope`** asks for `tickets:read` in this request, but the parameter might be missing. When it is present, check that the caller is allowed those scopes. When it is absent, run the same check against your default scope.

The `resource` and `scope` checks are two of the required checks. The issuer, signature, type, audience, time, caller and replay checks must also pass before a token is returned, along with the `aud_tenant` check if you use that identifier.